**Q: What should I have ready about our own work before drafting a DMCA notice with the ip-legal takedown skill, and why does it care so much about ownership?**

Step 1 of send mode, in Anthropic's claude-for-legal repository, asks four things. It wants the work's title or description (software, image, text, video, audio); its US Copyright Office registration number and date, if any; whether you own it outright or hold an exclusive license with takedown authority; and whether you ever licensed this use or a broader one that might cover it. The skill explains that ownership and authority are the first things §512(f) cases look at, so it wants both clearly on the record before drafting starts.